Ruby developers who want Sorbet types and streaming helpers when calling the Claude API use Anthropic's Ruby SDK, which RubyGems lists as `anthropic`, currently at `2.25.0`. PHP applications have their own official client, designed around value objects and the builder pattern. Anthropic's PHP SDK appears on Packagist under the name `anthropic-ai/sdk`, and its newest release is `1.25.0`.